**My impression is that Canto's agents are only coding assistants and haven't affected the financials. Is that right?**

No, on both counts. Anthropic's customer story on Canto, the digital asset management software company, says Canto now runs agents with Claude on go-to-market (GTM) motions, support tickets, code review, QA, and manual finance work, so engineering is only part of the picture. The story also reports a financial result: 5 points of cash EBITDA (earnings before interest, taxes, depreciation, and amortization) added in 2026. CEO Wain Kellum described the effort as "midstream" when he gave that figure.